**Q: New to this. Our Claude project has no eval suite yet. Can't I just time a change, see that it's faster, and call it done?**

You can time it, but the timing says nothing about whether the answers held up. An eval is what scores your application's output quality, and without one the quality impact of a latency change can't be checked.

The `/claude-api latency-optimize` workflow handles this openly. It skips its question about how much quality may drop and says instead: "No eval, so quality can't be checked. I'll label results 'quality not checked'." Changes remain proposals in that situation. The workflow calls a change a win only when an eval shows that quality held and a measurement shows that the wait fell on your workload.